Campers text a state park's assistant about fire rules, which rarely change, and trail closures, which change daily. The developer preloads the rules with source links but pastes the closure lookups in as plain text, so half of the answers have no attribution.

Search results on the Claude Messages API cover both kinds of content. A `search_result` block holds a `source`, a `title` and an array of text blocks. The fire rules can go into the user message as top-level `search_result` blocks, and the custom closure tool can return `search_result` blocks inside its `tool_result`. The two coexist in one conversation, and Claude cites from either.

Citations are off by default, so each block needs `"citations": {"enabled": true}`. A `tool_result` that contains a `search_result` can hold only `search_result` blocks. Managed Agents differs: it accepts these blocks only in tool results, and its `agent.message` events don't include citations.